**An image that pushes fine but never starts**

A container image that uploads cleanly yet silently fails to start in production is what happens when an x86_64 build is used for Anthropic's riv2025-long-horizon-coding-agent-demo repository. The reason is hardware: AgentCore, the container runtime for this archived Long-Horizon Coding Agent Demo, sits on AWS Graviton and needs ARM64. Its onboarding guide says to always pass the platform flag:

```bash
docker build --platform linux/arm64 -t <ECR_URI>:latest .
```